`DISABLE_COMPACT` changes the recovery advice that Claude Code's `/context` command prints. The command has two over-limit warnings: one beginning `Context exceeds`, shown when the conversation outgrows the model's context window, and one about being past a compaction window, such as the 200K boundary on 1M-context models. With `DISABLE_COMPACT` set, both of them name `/clear` instead of `/compact`.